**`"additionalDirectories"` in Claude Code's `settings.json`**

`"additionalDirectories"` is an entry that a team can add to its Claude Code `settings.json` configuration file. The folders it names are always included, so Claude has them without anyone passing the `--add-dir` flag or running `/add-dir` each time. It suits multi-repo work where the same extra folders are needed regularly.